Claude's memory is on by default on Free, Pro, Max, and Ultra plans, across web, desktop, and mobile, according to Anthropic's August 25, 2026 announcement. Saving sensitive topics to memory is a separate matter and is off by default. People who use Claude on iOS or Android need to update to the latest version of the mobile app to get the most recent updates.